**Q: I'm new to this. What does Anthropic's marketing plugin hook up to for data about product usage?**

The category you want is Product analytics. The marketing plugin in Anthropic's GitHub repository anthropics/knowledge-work-plugins includes an Amplitude MCP server for it, and lists Mixpanel and Google Analytics as other options. Inside the plugin files, the category is written `~~product analytics`, a placeholder that stands for whichever product analytics tool you connect. Note that the plugin has a separate Marketing analytics category, `~~marketing analytics`, whose included server is Supermetrics. Google Analytics is listed as another option under both categories, while Amplitude and Mixpanel appear only under Product analytics.